# Practice Exercise: Pick the Compliance API Activity Type

The Compliance API activity feed, `GET /v1/compliance/activities`, can be filtered with the `activity_types[]` query parameter. For each situation, name the value that records it.

**Situations**

1. A project is shared with an email address whose owner is not yet an organization member.
2. That share is withdrawn before the invitee joins.
3. The organization's default payment method changes.
4. A saved payment method is taken off the organization.
5. API billing moves up to the prepaid plan.
6. Someone views the cost report.
7. An attested mobile device presents an Apple App Attest assertion and asks for Anthropic API credentials in exchange.
8. An API key is created and later updated.

**Answers**

1. `pending_share_created`. A pending share can be for a project or for a skill, and it targets an email address that is not yet a member.
2. `pending_share_revoked`, which applies when the revocation happens before the invitee joined the organization.
3. `payment_method_updated`.
4. `payment_method_removed`.
5. `platform_billing_upgraded_to_prepaid`.
6. `platform_cost_report_viewed`.
7. `platform_app_attest_authentication`. The type records the attempt to make the exchange.
8. `platform_api_key_created` first, then `platform_api_key_updated`.

Situations 3 to 6 are all billing related and fit in a single request:

```http
GET /v1/compliance/activities?activity_types[]=payment_method_updated&activity_types[]=payment_method_removed&activity_types[]=platform_billing_upgraded_to_prepaid&activity_types[]=platform_cost_report_viewed
```